**The edit saved, but this session doesn't have it**

A cooking school's developer edits the agent that converts recipes to metric units while it is partway through several hundred recipes. The edit is accepted, and he expects the conversion in progress to pick it up.

Claude Managed Agents (beta) has two things he could update. One is the underlying agent. The other is the session's `agent`, a copy that the session keeps for itself. The conversion is a workflow run, meaning one execution of an agent-written program that runs many agents. While it is open, an update to the underlying agent is still accepted, but the session keeps its own copy.

Changing that copy means updating the session's `agent`, and this request returns 400 with `error.details.error_code: "workflow_run_open"` while any run is open. He can wait for each run's `workflow_run.status_ended`, or ask the agent to stop its runs, and update the session afterward.